**I want to confirm which of our models accept retention mode `none` before flipping it for Bedrock ZDR, but I can't find that check on `bedrock-runtime`. Am I missing something?**

You're looking on the wrong endpoint: only `bedrock-mantle` has this request. It's in AWS's data retention guide under "Check a model's effective mode and allowed modes".

Send it for every model that you use except Claude Fable before you set the mode of an Amazon Bedrock account with zero data retention (ZDR). If `allowed_modes` includes `none`, the account can use that model with ZDR. If it doesn't, leave the mode unchanged and contact your Anthropic account team. For an account or project that serves Claude Fable, don't change the mode; contact the team instead.